# Decision Guide: Does the Alma Listing Fit Your Needs?

The questions below help a Claude user judge whether to add Alma, an AI nutrition coach offered in the Claude marketplace. Each answer reflects what Alma's listing claims.

**Are you among the people Alma targets?**
Alma presents itself as built for anyone serious about eating better. Its stated range runs from everyday health optimizers to GLP-1 patients and performance athletes.

**Do you want detailed measurement of what you eat?**
Food tracking is Alma's starting point. Beyond recording what a user eats, Alma says it monitors 25+ micronutrients in each meal and produces a real-time score of diet quality, using Harvard's Alternate Healthy Eating Index.

**Do you want Claude to discuss your own diet?**
Here the connection matters. Alma's listing says that once Alma is linked to Claude, a user can put questions to Claude about their actual diet, receive personalized guidance, and close nutritional gaps faster.

**Does the tool set cover the data you care about?**
Five tools come with the Alma listing:

- `get_user_profile`
- `get_meal_data`
- `get_alma_score_data`
- `get_goals`
- `get_weight_history`

Someone interested in weight over time will find `get_weight_history` on the list, someone focused on targets will find `get_goals`, and someone following their Alma Score, the score that carries Alma's name, will find `get_alma_score_data`.

A user who answers yes to these questions can connect Alma through the "Add to Claude" link on its marketplace page.